Insight Timer in Claude lets a user request four named kinds of audio: guided meditations, breathwork, ambient soundscapes, and dharma talks. The request is made to Claude in conversation, and the content is then played in Insight Timer. This division, asking in Claude and listening in Insight Timer, is how the Claude marketplace listing describes the integration.